**Can I shorten the encrypted advisor output before resending it?**

*My conversation history has an advisor result containing an unreadable string. I figured it was noise, so I planned to truncate it or swap in a placeholder on the next request. Any problem with that?*

Yes, leave the string alone. In the beta Messages API, an `advisor_tool_result` block can hold content of type `advisor_redacted_result`, and its `encrypted_content` string is an opaque blob produced by a prior response. When you send it back in a later request, it must be round-tripped verbatim, meaning exactly the string you received. Truncating it, editing it or substituting your own text breaks that requirement. Store the value unchanged and copy it into the new request. `encrypted_content` is required on this object, while `stop_reason` is optional and may be null.